An auction house generates lot descriptions through the Claude API, and a leaner configuration has just come out ahead in testing. The developer's plan is to deploy tonight, switch off the tests and read the savings from the company's spend report. That report also covers a translation tool that uses the same API key.

The rollout has more stages. Keep-or-revert is decided locally, on eval evidence, which is done. Next comes a shadow-run, with the winning configuration running on live traffic before cutover; it roughly doubles production spend while active and needs its own approval. After cutover, the eval keeps running.

Savings are confirmed in the usage and cost reports only after cutover, and only where the traffic is attributable. A shared API key can prevent that, so a movement in this company's total cannot simply be credited to the lot-description change.